Ingrid manages laptops for an engineering department. The company's Claude apps gateway is now serving, and her first idea was to post its address in chat and ask each developer to type it in.

Managed settings do this job centrally. Ingrid pushes three settings to each developer's machine: `forceLoginMethod`, `forceLoginGatewayUrl`, and `parentSettingsBehavior: "merge"`. She can deliver them through her MDM (device management) tool or by writing the per-OS `managed-settings.json` file directly.

The timing needs care. Once these settings are deployed, Claude Code stops accepting a leftover API key or a claude.ai login as a sign-in. Developers who relied on either will need to sign in through the gateway, so Ingrid should plan the push together with her sign-in instructions. Claude Desktop has its own equivalent setting, `bootstrapUrl`.